**How the claude-for-manufacturing consolidated dataset contract grew: a timeline**

The consolidated dataset is the working file that the `data-consolidate` skill writes in the claude-for-manufacturing plugin (GitHub repository anthropics/claude-plugins-official). Data-dependent skills read it by default, though some read other sources as well, and `custom-connector` maps onto it. It feeds chain 1, RFQ to quote, at step 2 and chain 3, Morning plant pulse, at step 1. Its contract spells out tab and column names so that the writing skill and the reading skills agree on one shape.

**First writing.** By the contract's own account, inventory went missing the first time the file was written, because an input had been pulled without getting a tab. The rule that stands is that every pulled record type has a tab of its own. The `inventory` tab holds on-hand quantity by part and location. One on-hand total on the `parts` tab does not count, since containment needs the location.

**The v1 format.** The file is a single queryable Excel workbook with a tab for each entity. The writer can be swapped, because the contract is the shape of tabs and columns.

**Contract version 5.** The `production_work_orders` tab, which holds part, qty ordered, due date and status, gained the sales order that each job is built for, as `sales_order` / `sales_order_verbatim`. The value is null where the source holds no link.

**Contract version 6.** The same tab gained closed-job cost where the ERP holds it: `actual_material_cost`, `actual_labor_cost`, `actual_burden_cost` and `actual_subcontract_cost`, each with `currency`, plus `qty_completed`, `closed_date` and `revision`. All of these fields are nullable.